**Q: Can Claude's Microsoft Docs plugin check that my SDK calls are valid and not deprecated?**

That is the job of the plugin's `microsoft-code-reference` skill. It validates SDK code against two things: official API references and working examples. The plugin's marketplace listing says the skill confirms method signatures, parameter types and deprecation status before you ship, so the check is meant to happen ahead of release. One of the prompts suggested for the Microsoft Docs plugin asks for a check along these lines: "Verify that the method HttpClient.GetStringAsync exists in .NET 8".